A usage report grouped by API key can include tokens whose `api_key_id` is `null`, so code that maps each result to a key should handle that value. In the legacy Usage and Cost API for Claude Console organizations, a `null` there is expected for usage that no API key stands behind. That describes requests made from the playground in the Claude Console and from its predecessor, the legacy Anthropic Workbench.